**Q: I've built integrations for years, and I want a second look at our WhatsApp Cloud API configuration, webhooks included. What does the Automations.app plugin check?**

The relevant piece is `whatsapp-cloud-api-readiness`, one of the skills in WhatsApp Business Skills, the plugin that Automations.app lists in the Claude marketplace. Its job, as the listing describes it, is review, and five areas are named: WhatsApp Cloud API setup, permissions, webhook design, status handling and staging readiness. Webhook design is therefore explicitly covered. If your question later turns from configuration to diagnosing messages that fail, the same plugin has a separate skill for that, `whatsapp-deliverability-and-quality`.